Guests at a ski resort plan whole trips through a PHP chatbot whose output limit was sized for two-sentence answers about lift hours. When the bot asks Claude to boil down a week of chat, nothing usable comes back.

The bot is calling on-demand compaction, the Claude API beta (header `compact-2026-09-04`) in which a request with `"compaction": {"type": "summarize"}` returns a summary block in place of a reply. On that request `max_tokens` caps the entire call, and any thinking that precedes the summary counts against it. A call that hits the cap returns no summary.

The compaction request therefore needs its own, larger limit. On Claude Opus 5.6, which writes long summaries, that means at least 16,000. In PHP the parameter is spelled `maxTokens`, the same as in Java. C# and Go call it `MaxTokens`.